When an application sends Claude the same context again and again, the feature that lowers the cost is prompt caching. When its tasks don't need an immediate result, the fit is the Batch API, except in Claude Managed Agents sessions, which have no batch mode. A developer unsure where the spend is going should track token consumption and look at usage patterns for savings. Each of these Claude API cost strategies is separate from the choice of model.